**Q: New to this. Is "seconds saved" all I need to describe the outcome of optimizing our Claude API latency?**

Seconds are one of four figures. Each result also shows quality, cost per task and the number of runs behind it.

Under those figures, list what every change you kept contributes. How you state that depends on how you tested. If each change was measured alone, give its own measured ratio and label it as measured alone. If you ran a search over configurations, give how the result moves when that one change is removed. Don't make a billed run just to fill in the report.